**Forum thread: Go client on Amazon Bedrock, subagent calls my custom tool**

*Question.* I'm writing a Go service for Claude Managed Agents and plan to run it through Amazon Bedrock. A subagent will call a custom tool that my service implements. Are session threads offered there, and how do I send the tool's output back?

*Accepted answer.* Amazon Bedrock offers session threads (the separate thread that each agent gets in a multiagent session) in beta. The same beta status applies on the Claude API, Claude Platform on AWS, and Claude Models on Google Cloud (Anthropic managed). Requests need the beta header `managed-agents-2026-04-01`.

For the tool call, watch the primary thread, which is the session-level event stream. The subagent's call is cross-posted there as an `agent.custom_tool_use` event. Run your tool and post a `user.custom_tool_result` event that identifies the call with `custom_tool_use_id`. In Go that field is `CustomToolUseID`, the same spelling as in C#, while Java uses `customToolUseId` and PHP uses `customToolUseID`.

*Follow-up from the asker.* I opened the subagent's stream as well, and my result appears in both places with different IDs. Did I send it twice?

*Reply.* Probably not. A single response can appear on the primary thread and on the subagent's thread with different `ID` values. Compare `Type` and `CustomToolUseID` to recognize the pair, or `Type` and `ToolUseID` for a `user.tool_confirmation`.

*Moderator's note.* For readers who arrive here while comparing platforms: no Managed Agents sub-feature, session threads included, is eligible for HIPAA. The Managed Agents data-handling status applies to `/v1/agents`, `/v1/sessions` and `/v1/environments`.